**Q: I remember that a garbage response from our proxy could kill running sessions on a Claude Code self-hosted runner. Is that still a risk, and can I see these events in metrics?**

That was the behavior before v2.1.246, when the runner read a malformed work-poll response as an empty work queue, which could end its live sessions or make it exit. From v2.1.246, a response whose body isn't the queue's expected JSON is rejected. The runner retries on its failed-poll schedule and keeps serving the sessions it already has.

For monitoring, each rejection is counted under the `transport` kind of the `claude_code_self_hosted_runner_poll_errors_total` metric. Self-hosted environments run Claude Code cloud sessions on runners in your network and are in public beta on Team and Enterprise plans.